**Q: We run a nightly Claude API job, and nobody looks at the results until well after it finishes. I was about to tune its latency. Where do I start?**

Don't start there. When nobody is waiting on the results, latency optimization is the wrong workflow. The fit is cost optimization, the `cost-optimize` workflow, together with Batch Processing.

If the same codebase also has an interactive path where people do wait, treat it as separate traffic. Profile, rank and report the interactive path and the nightly job apart, because one blended number misleads. Put latency work into the path with a person waiting, and cost work into the unattended job.